**Q: Anthropic Go SDK: must I pass the API key in code, or can it come from the environment?**

It can come from the environment. If you create the client with no API key option, the key defaults to the `ANTHROPIC_API_KEY` environment variable, which the SDK reads with `os.LookupEnv`:

```go
client := anthropic.NewClient()
```

To supply the Claude API key explicitly, pass the `WithAPIKey` functional option from the `github.com/anthropics/anthropic-sdk-go/v2/option` package:

```go
client := anthropic.NewClient(
	option.WithAPIKey("my-anthropic-api-key"),
)
```

Both forms give you a client on which you call methods such as `client.Messages.New`. The only difference is where the key comes from.